An operations manager, Henrik, asked Claude to rewrite several files during a task and now wants to see exactly what it read, what it wrote, and which permissions he granted. He has been scrolling back and taking screenshots.

Claude Desktop on third-party (3P) already records this in a session audit log. As a session in the Claude tab runs on the device, the app writes `audit.jsonl` in the session's working directory, under `local-agent-mode-sessions/` in the application-data directory. It appends the full text of the user's prompts, Claude's responses, and tool inputs and results, such as the text of a file that Claude reads or writes.

The file also records any thinking text that Claude returns, permission decisions, and session details such as the model and token usage. Code sessions don't write this file, so it covers Henrik's task only because it ran in the Claude tab.